**Question.** I skimmed `cleanup.sh` in an Agent Skill we want to deploy and it looks fine. Is reading it enough, or do I actually have to execute it?

**Answer.** Execute it as well, in a sandboxed environment. Reading is the first step of the enterprise review checklist for Agent Skills, and verifying behavior is the second: run each bundled script in a sandbox and confirm that what it does and what it outputs match the Skill's stated purpose and description.

Scripts in a Skill's directory (`*.py`, `*.sh`, `*.js`) run with full environment access, so the risk tier assessment rates code execution as High concern. To list the scripts you need to test:

```bash
find my-skill/ -name "*.py" -o -name "*.sh" -o -name "*.js"
```